Nadia coordinates volunteers for a regional food bank. She has a table of monthly donations and needs a clean picture of the trend for a printed newsletter, plus a version that board members can explore on screen.

The claude-tag-data-viz plugin, in the GitHub repository anthropics/claude-tag-plugins, is the one built for this. It lets @claude (Claude Tag) compose polished charts from tabular data, in three output forms: PNG, SVG or self-contained interactive HTML. Nadia could use a PNG or SVG for the newsletter and the interactive HTML for the board.

The plugin differs from the repository's service plugins in what it carries. It is a helper plugin that uses the same `skills/<name>/` layout, but it ships a Python charting kit instead of curl scripts.